**`CLAUDE_CODE_FORK_SUBAGENT`**

`CLAUDE_CODE_FORK_SUBAGENT` set to `0` turns off fork mode in Claude Code, which lets Claude wait for a subagent in an interactive session. One place to set it is `settings.json`:

```json
{
  "env": {
    "CLAUDE_CODE_FORK_SUBAGENT": "0"
  }
}
```

After saving, run `claude` again from your shell or open a new VS Code conversation. Then ask Claude to wait whenever you need a result first, for example "run the reviewer subagent and wait for its report".